After copying a cURL request into her PHP code, a developer building a wedding-venue booking site is unsure what to import and how to spell the arguments. Her goal is to get inquiry emails back as fixed-shape JSON.

The feature is structured outputs, where the Claude API constrains Claude's response to a JSON schema. The Claude PHP SDK sends a raw schema using two classes, `Anthropic\Messages\OutputConfig` and `Anthropic\Messages\JSONOutputFormat`. Its `$client->messages->create()` method takes camelCase named arguments: `maxTokens` and `outputConfig`, where the raw JSON body has `max_tokens` and `output_config`.

```php
use Anthropic\Messages\OutputConfig;
use Anthropic\Messages\JSONOutputFormat;

$client = new Client();

$message = $client->messages->create(
    maxTokens: 1024,
    messages: [['role' => 'user', 'content' => $inquiry]],
    model: 'claude-opus-5-6',
    outputConfig: OutputConfig::with(format: JSONOutputFormat::with(schema: $schema)),
);
```

Here `$schema` is her associative array, `$inquiry` is the email text, and `'claude-opus-5-6'` selects Claude Opus 5.6.